A fashion label's e-commerce counsel finds the brand's lookbook images copied on a site hosted in Germany, with a second copy on a platform in India. She wants to send the same US-style copyright removal notice she uses at home.

The takedown skill in the ip-legal plugin of Anthropic's claude-for-legal repository does not handle non-US regimes, because the DMCA is US-specific. For the EU DSA, the UK OSA, the India IT Rules and other regimes, it tells Claude to flag the matter and route it elsewhere.

The flag comes before drafting. If the service provider, the content or the infringer sits outside US jurisdiction, `/ip-legal:takedown` raises that first, noting that an EU DSA notice, a UK OSA notice or a local-regime instrument may be needed instead of, or in addition to, a DMCA notice. Her German and Indian matters would both be flagged at that point.